**Briefing: the Navan plugin for Claude**

Navan is one of the plugins in the Claude marketplace, where its page is claude.com/marketplace/plugins/navan. The listing summarizes its purpose in one line: "Access and analyze your Navan financial and travel data". An "Add to Claude" link sits beneath that line.

*What the listing says users can do.* The description covers three kinds of work, and it says that all of them happen via Claude.

1. Travel: users can book and manage travel.
2. Analysis: users can query and analyze transactions, reimbursements, cards, receipts, policies, bookings "and more".
3. Decisions on expenses: users can approve an expense, reject it or request more information about it.

The third item means that the plugin, as its listing describes it, goes beyond reading data. Approving, rejecting and asking for more information are presented as actions that a user takes on an expense.

*How the tools are named.* Below the description, the listing gives the names of the plugin's tools. Every name begins with one of four prefixes, each made of two words joined by three underscores:

- `company___user_`
- `expense___admin_`
- `expense___manager_`
- `expense___user_`

The groups differ greatly in size. Most of the tool names shown on the Navan page start with `expense___admin_`, and the other three prefixes together cover only a small part of the list. Three of the four prefixes begin with `expense`, and one begins with `company`.